# Troubleshooting: the TypeScript MCP client does not connect to its server

**Applies to:** the TypeScript chatbot client from the Model Context Protocol (MCP) "Build an MCP client" tutorial, which is launched as `node build/index.js <server_command> [args...]` and starts the MCP server itself.

**Symptom:** the client fails before it lists any tools.

**Match the message first.**

| Message | What to check |
|---|---|
| `Error: Cannot find module` | The build folder, and whether TypeScript compilation succeeded |
| `spawn uv ENOENT` or `spawn node ENOENT` | Whether the named command (`uv` or `node`) is available |
| `Connection closed` | The server path, and whether the server command starts when run directly |

**Then isolate the server command.**

1. Run the server command alone, without the client, and confirm that the server starts.
2. Switch to an absolute path if a relative one is not working:

```bash
# Relative path
node build/index.js node ./weather/build/index.js

# Absolute path
node build/index.js node /Users/username/projects/weather/build/index.js
```

3. Start a Python server that is a `uv` project with `uv --directory <folder> run <file>`, which makes it run with its own dependencies.
4. On Windows, write the path with forward slashes, as in `C:/projects/weather/build/index.js`, or with escaped backslashes, as in `C:\\projects\\weather\\build\\index.js`.

**Confirm the fix.** An Anthropic API key is not needed for this test. When `ANTHROPIC_API_KEY` is unset, the client still connects and lists the server's tools, and that list shows the connection works. It then reports "No ANTHROPIC_API_KEY found", proposes `export ANTHROPIC_API_KEY=your-api-key-here`, and ends without opening the chat loop.